**Q: If an MCP tool takes ten minutes, is Claude Code just frozen until it returns?**

No. When an MCP tool call in the main conversation runs past two minutes, Claude Code automatically moves it to a background task. Claude keeps working on other things and gets the result when the call ends.

Code Mode has a longer wait: a call made from code waits up to ten minutes before it becomes a background task, so that the code can get the result. Some calls aren't backgrounded at all, including calls to IDE servers and most calls from subagents. You can follow a backgrounded call with `/tasks`.